`pip install anthropic` installs the Anthropic Python SDK, the package that Python code uses to work with Claude Managed Agents. After installation, the package is loaded under the same name, `anthropic`, and its client class gives access to the Managed Agents calls in the beta namespace, such as `client.beta.agents.create` and `client.beta.sessions.create`.

```bash
pip install anthropic
```

```python
import anthropic

client = anthropic.Anthropic()
```